Telemetry from Claude Code is meant to feed an organization's specific value assessment framework, because usage varies with circumstances. It shifts with whether work is a simple bug fix or an architectural review, whether a developer favors "ultrathink" for complex analysis or iterative conversation, whether a project is in initial development, maintenance or refactoring, and whether people work alone or pair program with Claude. Kashyap Coimbatore Murali gives this advice, naming workflow complexity, developer preferences, project phase and team collaboration patterns, in "A quickstart to measuring the return on your Claude Code investment" in Anthropic's claude-code-monitoring-guide repository.